The Quick Diagnostic Workflow in the Zoom plugin's troubleshooting checklist for the Zoom Meeting SDK for Windows is a flowchart of four questions asked in a fixed order. It asks whether the code compiles, whether authentication succeeds, whether the meeting join succeeds, and whether video capture works. The first "no" sends the reader to the matching part: "Build Issues Checklist", "Authentication Issues", "Meeting Join Issues" or "Video Capture Issues". The plugin lives in Anthropic's knowledge-work-plugins repository.